Tomás maintains a script that summarizes news articles in bulk for a local paper. It treats a finished job as a fully successful job and reads a message from every item. He wonders what happens when one article's request didn't go through.

With the Message Batches API, he should check each request's outcome even after the batch's `processing_status` is `"ended"`. The Claude Cookbook batch processing example (October 8, 2024), written with the Anthropic Python SDK, handles four values of `result.result.type`: `"succeeded"`, `"errored"`, `"canceled"` and `"expired"`. It reads `result.result.message` only for succeeded requests.

```python
for result in client.beta.messages.batches.results(batch_id):
    if result.result.type == "succeeded":
        text = next(b.text for b in result.result.message.content if b.type == "text")
        print(f"Content: {text[:200]}...")
    elif result.result.type == "errored":
        print("Request errored")
    elif result.result.type == "canceled":
        print("Request was canceled")
    elif result.result.type == "expired":
        print("Request expired")
```

Here `client` is `anthropic.Anthropic()` and `batch_id` is the ended batch's ID.